You open the browser console of your self-hosted Claude Managed Agents server, and it reports that logging in isn't set up on this server. The server API key is no way around the message, as the console doesn't take it. Ask an administrator to set up sign-in, a step that is done once.